**Decision guide: the port's output differs from what looks right**

These decisions follow amendments proposed in the run1-toml difference report, an artifact of the first dogfood run of Anthropic's code-migration-kit-with-claude-code. That report compared Translation A (rulebook) and Translation B (scratch baseline) of toml 0.10.2's `encoder.py` into TypeScript.

**Is the Python original itself defective, emitting malformed output or crashing?** Reproduce the defect bug-for-bug and mark the site:

```text
BUG(port): <repro>
```

Amendment 1 proposed adding this to rulebook section S0, the section whose posture is "translating, not improving". The marker would be the third greppable one, joining TODO and PERF. Nested inline tables are a case in point: Python emits `t = { a = { x = 1 }\n, b = 2 }`, with a newline inside the table.

**When does the fix go in?** Only in a flagged post-parity patch. Until then, parity scenarios assert the defective output.

**Why mark it, if the behavior already matches?** The report gave two reasons from the run. With no written policy on inherited bugs, B's author had to guess one. A did reproduce the bugs, but left nothing a search could find to show that they were bugs.

**Is the difference only a language's spelling of an empty value?** Declare it accepted. When `null` reaches `dump_value` or `dump_inline_table`, the port renders `"null"` where Python renders `"None"`. Amendment 7 proposed extending the None→null rule to accept that text difference and have it parity-normalized.

**Would removing the entry be tidier?** Amendment 7 forbids it: null entries inside inline tables must be emitted and never skipped. B's `dumpInlineTable` had silently dropped them, while A's literal port kept them.